# What a compaction block means for an unfinished tool call

Async tools on the Claude Messages API let an application answer a slow custom tool call with a `tool_result` whose `status` is `"running"` and send a late result, another `tool_result` for the same call, afterward. The API reads a call's state only from the conversation, which limits how history can be shortened.

Only one kind of compaction remains usable. Compaction on demand, the `compaction` parameter, returns a 400 error when `messages` contains a running result or a late result, even after every call has ended. The `compact_20260112` edit, which compacts at a token threshold, is a separate mechanism and is supported.

That edit produces a `compaction` block, and two questions decide whether the earlier messages may go:

1. **Is there a summary?** A block whose `content` is `null` has none. The API ignores it and nothing is compacted, so the original messages stay.
2. **Was a call running at the block?** It was if its latest result before the block has `status: "running"`. The earlier messages then stay even after the call ends. They let the call accept later results as usual, with or without a summary in the block. If they are missing, a request carrying a later result of that call gets a 400 error.

Retained messages can be dropped at a later block that has a summary and no running call. Dropping them also undoes any `tool_addition` or `tool_removal` block among them. Requests that send the `thread` field have further limits.

Token counting follows the rules of a Messages request and reflects this state. Its total covers any call that Claude still receives after a compaction summary, along with the wait tool (which Claude calls to wait for results) and the text that the API adds to results.